**Q: What name do I use for the advisor tool in a Claude Code deny rule or a hook matcher? I can't find one.**

There is no such name. The advisor tool is a server tool, meaning that the API runs it. Claude Code doesn't implement it, so it has no name that you can reference in permission rules or hook matchers.

This differs from Claude Code's built-in tools. Names such as `Bash`, `Edit`, and `WebSearch` are the exact strings you put in permission rules, subagent tool lists, and hook matchers. The advisor tool has no equivalent string, so you can't target it with an `allow` or `deny` entry or match a hook to it by name.